A 31-day Claude Platform usage or cost report grouped by project or by as many as 5 project tags needs `time_bucket_width` to be `1d` or left unset, with no other dimension such as `model` in `group_by`. Finer buckets shorten the range and allow at most 1 grouped tag: 3 days with `1h` and 6 hours with `1m`. In the Usage and Cost Analytics API, `cost_type` and `token_type` don't count as other dimensions. Project reporting is in beta (`analytics-usage-cost-2026-08-24`).